# What an External Storage is on Google Cloud

Enterprise Frontier Safeguards (EFS), which is in beta, offers customer-owned storage: a workspace's Sealed Safety Data is kept in a bucket in your own cloud account. When that bucket lives in Google Cloud Storage and you script the setup with the Admin API, the first call is a registration.

Registration creates an External Storage. This object is Anthropic's record of your bucket, and the Claude Console shows the same record under the name "storage destination". Nothing is created in Google Cloud at this point. The call tells Anthropic which bucket you intend to use, so that the Console can fill in the Terraform commands that build it.

That order explains the naming rule. Because the Terraform file creates the bucket, `provider_config.bucket_name` has to be a new name. It takes 3 to 63 lowercase letters, digits, and hyphens, with a letter or digit at each end. Names that begin with `goog` or contain `google` aren't allowed.

A successful registration returns a record like this one:

```json
{
  "type": "external_storage",
  "id": "estrg_01SDCCSbTxrXDpWc1phhtcfK",
  "display_name": "Claude retention",
  "user_profile_id": null,
  "provider_config": {
    "type": "gcp",
    "project_number": "123456789012",
    "bucket_name": "acme-claude-retention",
    "region": "us-east5"
  },
  "status": {
    "type": "pending_configuration"
  },
  "setup_template_version": null,
  "created_at": "2026-10-08T17:00:00Z",
  "updated_at": "2026-10-08T17:00:00Z"
}
```

Save the `id`, since later steps need it. The new record's status is `pending_configuration`.

If you spot a wrong value in `provider_config` before any workspace uses the bucket, the way to change it is to delete the External Storage and register the bucket again with the right value.